# Questions and Answers on Report Assembly in the initiating-coverage Skill

Report Assembly is Task 5 of the initiating-coverage skill in Anthropic's anthropics/financial-services repository. It compiles earlier research, modeling, valuation and chart work into the final equity research initiation report.

**Does Claude build the Word file with Python?**
The skill says not to. It directs Claude to its built-in DOCX skill for the Word document and its XLSX skill for the Excel data from Tasks 2 and 3, in place of Python libraries. The markdown files from Tasks 1 and 3 are opened with the Read tool. All of this is done through actual file operations, following the instructions in `references/task5-report-assembly.md`.

**How long must the report be?**
The specification is 30-50 pages and 10,000-15,000 words, with 30 pages and 10,000 words as minimums. It also calls for 25-35 embedded charts, 12-20 tables and clickable hyperlinks in a professional DOCX.

**May Claude shorten the report to save tokens?**
No. The instruction is to use the full token budget, and skipping or abbreviating parts of the report is forbidden.

**What about stand-in text?**
Three examples are named as things never to write: "This section would include...", "Charts would be inserted here..." and "See financial model for details...". In each case Claude is to supply the actual text, charts or details. The standard the skill sets is work indistinguishable from research by JPMorgan or Goldman Sachs.

**Is a short summary delivered with the report?**
It is not. The only deliverable is `[Company]_Initiation_Report_[Date].docx`, with no executive summaries, "highlights" documents or extra files.